The `file` argument of `client.files.upload` in the Python SDK takes a three-part tuple: the filename, a file handle opened in binary mode, and the MIME type. The call stores the file through the Claude Files API and returns an object whose `id` attribute is the file ID for later requests.

```python
uploaded = client.files.upload(
    file=("document.pdf", open("/path/to/document.pdf", "rb"), "application/pdf"),
)
file_id = uploaded.id
print(file_id)
```